The developer of an IT help desk tool wants a timeline of what happened to an employee's Claude account, and has been guessing at event names.

The Compliance API Activity Feed defines a fixed group of account-level activities, which belong to a member's account and carry a `null` `organization_id`:

- Email link and social sign-ins: `magic_link_login_succeeded`, `social_login_succeeded`
- Sign-out and deletion: `user_logged_out`, `account_deleted`
- Trusted devices: `trusted_device_enrolled`, `trusted_device_credential_rotated`, `trusted_device_revoked`
- Step-up verification: `step_up_authentication_succeeded`, `step_up_authentication_failed`, `step_up_credential_enrolled`
- Personal settings: `claude_user_settings_updated`

The tool reads them from `GET /v1/compliance/activities` with a key for the parent organization and matches each entry's `type` against these eleven values. They are recorded only for members on an email domain the parent organization has verified. A `claude_user_settings_updated` entry that has an `organization_id` belongs to that organization instead.